On a network where Claude Code must go through a proxy to make its organization settings and policy requests, the choice of environment variable matters. Claude Code 2.1.323, released on November 12, 2026, changed these two kinds of request so that they skip a proxy defined by `ALL_PROXY` and nothing else. The variable to set for them on such a network is `HTTPS_PROXY`.